`ANTHROPIC_BASE_URL` can name a proxy for the model calls of a self-hosted Claude Managed Agents server, and that proxy might not accept requests for server-side fallback. Such requests carry a `fallbacks` field and the header `anthropic-beta: server-side-fallback-2026-07-01`. The server adds both while `inference.model_fallback` (`CMA_INFERENCE__MODEL_FALLBACK`) keeps its default of `true`, a setting that applies to the `anthropic` provider only. If the proxy replies with a `400` or a `422`, the server makes the call a second time and leaves out the field and the header.